**The Claude Approvals check is green but GitHub still blocks the merge. We've always required two approvals on that branch. What gives?**

The two-approval setting is a likely cause. Where you require the **Claude Approvals** check, set GitHub's required approvals to no more than one. With a higher number, a pull request can stay blocked after the check passes.

GitHub and Approvals count differently. GitHub can count Claude's approving review as one approval, but it doesn't count an author who fills a seat or an `@claude approve` comment.

To keep asking for more people, move that requirement into your Approvals policy file, using `seats`, where a rule states how many people have to approve. For two non-authors:

```yaml
seats: [{ count: 2, from: [humans, "!pr/authors"] }]
```